**Q: My app lets someone upload a single short recording and wait on the page for the transcript. I'm thinking Zoom Scribe's fast mode is the fit here. Am I right?**

Yes, that case matches the guidance. The Scribe skill in the partner-built Zoom plugin (`anthropics/knowledge-work-plugins`) recommends fast mode, the synchronous `POST /transcribe` call that returns JSON immediately, when a user uploads one file, when latency matters more than throughput, or when file size and duration are manageable. It lists a fourth case too: building pseudo-streaming, meaning repeated short uploads of microphone chunks from a browser UI. A single short upload with a user waiting touches the first three of those.